# How the call returns: awaited and direct requests in four Anthropic SDKs

A first request to the Claude API's Messages API carries a model, a max-tokens value and a list of messages. The starter programs for the Anthropic SDKs differ in how the calling line receives the reply. In each fragment below, `client` is that SDK's client object.

**Python calls directly.** In `quickstart.py`, the `anthropic.Anthropic()` client is used with no `await`, and the values travel as keyword arguments. Running `python quickstart.py` then prints `block.text` for each block in `message.content` whose `type` is `"text"`.

```python
message = client.messages.create(
    model="claude-opus-5-6",
    max_tokens=1000,
    messages=[{"role": "user", "content": "Why is the sky blue?"}],
)
```

**TypeScript awaits.** The method name matches Python's, but the values form one object. Afterward, `console.log(block.text)` runs for blocks of `message.content` where `block.type === "text"`.

```typescript
const message = await client.messages.create({
  model: "claude-opus-5-6",
  max_tokens: 1000,
  messages: [{ role: "user", content: "Why is the sky blue?" }]
});
```

**C# awaits a typed request.** `client.Messages.Create` receives a `MessageCreateParams` object, and the question goes in a `UserMessageParam`.

```csharp
var message = await client.Messages.Create(new MessageCreateParams
{
    Model = Model.ClaudeOpus5_6,
    MaxTokens = 1000,
    Messages = [new UserMessageParam { Content = "Why is the sky blue?" }],
});
```

**Go returns two values.** `client.Messages.New` needs a context ahead of its `anthropic.MessageNewParams` struct. It yields a message together with an error, and the error is checked before the message is touched.

```go
message, err := client.Messages.New(context.Background(), anthropic.MessageNewParams{
	Model:     anthropic.ModelClaudeOpus5_6,
	MaxTokens: 1000,
	Messages: []anthropic.MessageParam{
		anthropic.NewUserMessage(anthropic.NewTextBlock("Why is the sky blue?")),
	},
})
if err != nil {
	log.Fatal(err)
}
```